Sometimes Claude knows the exact words it wants to change in a saved note, and sometimes it knows the line number where new text belongs. Matching words calls for a string that occurs verbatim and only once, passed as `old_str` to `str_replace`. A line number is passed as `insert_line` to `insert`. Neither edit makes sense on a folder, so your application answers a directory path with a "file does not exist" error in both cases. These are the two partial-edit commands of the Claude API memory tool.